# Studying Spatial Context: resolVI and DestVI Compared

The scvi-tools skill in the Bio-Research plugin (`anthropics/knowledge-work-plugins`) documents two spatial transcriptomics methods. DestVI estimates cell type proportions per spot from a single-cell reference and stores them in `prop_` columns. resolVI learns cell type assignments directly from spatial data, saved as `resolvi_celltype`. Each method leads to a different way of asking where cell types sit relative to one another.

| Question | Starts from | Label or grouping | Main call |
|---|---|---|---|
| How do cell type neighborhoods differ? | resolVI model | `resolvi_celltype` | `model.differential_niche_abundance` |
| Which cell types co-occur? | DestVI proportions | `dominant_type` | `sq.gr.co_occurrence` |
| How do proportions vary by region? | DestVI proportions | `leiden` clusters | `groupby('leiden')` |

**resolVI niche abundance** cannot run without a spatial neighbor graph, which squidpy (`sq`) builds with `coord_type="generic"`:

```python
sq.gr.spatial_neighbors(adata, coord_type="generic")
niche_results = model.differential_niche_abundance(
    groupby="resolvi_celltype",
    group1="T_cell",
    group2="Tumor",
    neighbor_key="spatial_neighbors"
)
```

**DestVI co-occurrence** also begins with a neighbor graph. Because DestVI yields proportions, each spot is first given the cell type whose column is largest, and the `prop_` prefix is removed from the name:

```python
sq.gr.spatial_neighbors(adata_spatial)
prop_cols = [f'prop_{ct}' for ct in cell_types]
adata_spatial.obs['dominant_type'] = adata_spatial.obs[prop_cols].idxmax(axis=1)
adata_spatial.obs['dominant_type'] = adata_spatial.obs['dominant_type'].str.replace('prop_', '')
sq.gr.co_occurrence(adata_spatial, cluster_key='dominant_type')
sq.pl.co_occurrence(adata_spatial, cluster_key='dominant_type')
```

**DestVI regional enrichment** keeps the full proportions. Scanpy (`sc`) clusters the spots into regions, the proportion columns are averaged per cluster, and seaborn (`sns`) draws the transposed table:

```python
sc.pp.neighbors(adata_spatial)
sc.tl.leiden(adata_spatial, resolution=0.5)
region_props = adata_spatial.obs.groupby('leiden')[prop_cols].mean()
sns.heatmap(region_props.T, annot=True, cmap='viridis')
```